One developer codes with a pay-as-you-go API key from a Commercial organization, and another works through Claude Enterprise. Both use Claude Code and both can be covered by zero data retention (ZDR), but not by the same offering. The first depends on the organization holding a Legacy ZDR arrangement for the Claude API. The second depends on Anthropic having enabled a separate offering for the organization, named ZDR for Claude Code on Claude Enterprise. With metrics logging enabled, productivity data such as usage statistics is exempt from ZDR.